A manufacturing company turns on co-authoring for files with sensitivity labels, and its Microsoft 365 administrator then notices the Claude Office add-in running on a workbook that a name-based rule should have blocked. Once a tenant enables that option, Office can store the label in `docMetadata/LabelInfo.xml` instead of the document's custom properties. That file holds the label's GUID but not its name.

An `access_policies` rule that compares names can't match a label stored only there. A `deny` by name alone lets the file through, and an `allow` by name alone doesn't admit it. The remedy is to pair every name rule with the label's `mip_label_guid` in the same resource, using each sublabel's GUID for a parent group:

```json
"identifiers": [
  { "type": "mip_label_name", "startsWith": "Confidential - " },
  { "type": "mip_label_guid", "equals": "<guid>" }
]
```

The build script that generates the manifest warns on any statement with a name rule and no GUID rule.